Friday afternoon, an intern at a catering company updates the Claude library so the event-menu planner can use a capability she read about. She reruns the script, and the capability isn't there. She starts rewriting her code, assuming she misread how to call it.

Before rewriting anything, she should check which release is running. When an upgrade of the Anthropic Python SDK to the latest version doesn't bring the expected new features, the likely cause is that the Python environment is still using an older version of the `anthropic` package. The SDK exposes its runtime version, so the check takes one line placed in the planner itself:

```python
import anthropic

print(anthropic.__version__)
```

If the printed number is lower than the release she meant to install, the environment running the planner is the problem, and her calling code may be fine.